`tscc_historical_pricing_summaries` is the tool in the Time Series category (`~~time-series`) of the LFA MCP Server, which provides LSEG (London Stock Exchange Group) analytics. It returns historical pricing summaries for any RIC, the instrument identifier it takes. Two kinds of interval are supported: interday, meaning daily, weekly or monthly, and intraday, ranging from 1 minute to 1 hour.